A used-bookshop owner values a collection with an assistant, sharing cover photos, a dealer's price list as a document, a file placed in a container and links that Claude fetched. After the app shortens the chat, the owner asks about the third cover again, and the photo is no longer in the conversation.

The app uses on-demand compaction, a Messages API beta on select models (header `compact-2026-09-04`). It yields a `compaction` block holding a text summary, which replaces the earlier messages. Four kinds of content in those messages cannot ride along in the summary: images, documents, `container_upload` blocks and fetched URLs. All are gone once the block takes over.

The app should restate or re-upload whatever a later turn depends on. Here that means attaching the cover photo again in the owner's new `user` turn, or restating the prices still under discussion.